**How to build a cash forecast from Zoho Books with cash-flow-snapshot**

These steps follow the instructions that the cash-flow-snapshot skill, in Anthropic's small-business plugin, gives Claude when Zoho Books is the connected accounting ledger.

1. Get the organisation record with `get_organization`.
2. Establish cash by calling `list_bank_accounts` and summing `current_balance` across the active accounts.
3. Collect accounts receivable (AR, money owed to the business) from `list_invoices` with `status=unpaid`. Keep each invoice's `due_date`, and use `response_option=1` for the summed balance.
4. Assemble accounts payable (AP, money the business owes) from two places: open results of `list_purchase_orders`, and `list_expenses` with `status=unbilled`.
5. Obtain recurring fixed costs from the owner or from recurring expenses. The skill notes that Zoho Books gives it no bill object and no cash-flow report.
6. Build the forecast from invoice due dates and purchase-order expected dates. It is not a ledger projection, and the sources line, which lists what the forecast was built from, has to say so.

**If a second ledger is also connected**

An owner may have Zoho Books connected alongside another ledger such as Xero or QuickBooks. The skill's rule for this case is "read both, total from one." Claude asks the owner which ledger is the source of record and names that ledger in the output. Every total, including the opening balance, AR and AP, is taken from it. The other ledger is consulted only for detail that it alone holds, and the same figure is never added across the two. If the owner names the other ledger as the record, the Zoho Books cash, AR and AP figures from steps 2 to 4 do not serve as the totals.